The usage graph for a genealogy research agent has a sawtooth shape. `cache_creation_input_tokens`, the count of tokens written to the prompt cache, stays low through archive searches and then jumps whenever the user types a follow-up. The agent runs with thinking enabled on a Sonnet model older than Claude Sonnet 4.6.

This is model-specific behavior on the Claude API. On Opus models before Opus 4.5, Sonnet models before Sonnet 4.6, and Haiku models through Haiku 4.5, a regular (non-tool-result) user message sent with thinking enabled strips previously cached thinking blocks from context. Every message after the first stripped block falls out of cache, hence the spike on turns where a plain user message follows tool use.

Claude Sonnet 4.6 and later, Opus 4.5 and later, and Haiku 5.5 preserve previous-turn thinking blocks by default, so the same request leaves the messages cache valid there.